The `thinking` field in a Claude Fable 5.2 Messages API response is display text only. During a migration from Claude Opus 4.8, check every piece of code that parses this field and confirm that it uses the content for display and nothing else. To get something readable to show, set `thinking.display` to `"summarized"` in the request, which returns summaries of the model's thinking.